**Q: Didn't I already answer "internal or customer use" during the application? Why is EFS setup asking again, and does it matter?**

The question appears at two points when you get Enterprise Frontier Safeguards (EFS, in beta) through a vendor. In the application, Anthropic's Verification Portal can ask it about a cloud account you link, and changing that answer later can take a support request. During EFS setup, after approval, you answer how each organization is used, and selecting **Customer use** is a choice your company can't undo itself.

Both answers deserve care, so check the setup guide's definitions of internal use and customer use first. Through the vendor, approval covers only your company's internal use, which the application asks you to confirm.